**Update a Vault on Claude Platform on AWS**

Claude Platform on AWS serves Update a Vault, a Managed Agents beta endpoint for changing a vault (the credential store that agents use during sessions), at `https://aws-external-anthropic.$AWS_REGION.api.aws/v1/vaults/$VAULT_ID`. The curl example signs the request with `--aws-sigv4` and `--user`, then adds a session token header and a workspace ID header next to the version and beta headers.

```bash
curl https://aws-external-anthropic.$AWS_REGION.api.aws/v1/vaults/$VAULT_ID \
    -H 'Content-Type: application/json' \
    -H 'anthropic-version: 2026-10-21' \
    -H 'anthropic-beta: managed-agents-2026-04-01' \
    --aws-sigv4 "aws:amz:$AWS_REGION:aws-external-anthropic" \
    --user "$AWS_ACCESS_KEY_ID:$AWS_SECRET_ACCESS_KEY" \
    -H "x-amz-security-token: $AWS_SESSION_TOKEN" \
    -H "anthropic-workspace-id: $ANTHROPIC_AWS_WORKSPACE_ID" \
    -d '{
          "display_name": "Example vault",
          "metadata": {
            "environment": "production"
          }
        }'
```